A kayak-tour company's booking chat creates one `Anthropic` client at startup and reuses it for every message, on the assumption that the connection carries the conversation along. A customer picks the sunset paddle, asks "how long is it?", and Claude has no idea which tour is meant.

The Claude API is stateless: it holds no record of the conversation between requests. The application keeps the history and includes all earlier `user` and `assistant` turns in `messages` every time. In the TypeScript SDK:

```typescript
const messages: Anthropic.MessageParam[] = [
  { role: "user", content: "I'd like the sunset paddle." },
  { role: "assistant", content: "Great choice. For how many people?" },
  { role: "user", content: "Two. How long is it?" },
];
```

The whole array goes to `client.messages.create`, and the next call sends it again with the newer turns added. The one exception to resending everything is a conversation that uses a message thread.